Since the agent can't read the key, does it matter that the key is an administrator's? A developer at a dance studio asks this while connecting a newsletter-drafting agent to a mailing service, where the agent only has to save drafts but the key can also send campaigns and delete lists.

It matters. In Claude Managed Agents (beta), an `environment_variable` vault credential hides the value behind a placeholder that's substituted as requests leave the sandbox, yet those requests still carry the key's full authority. Whatever the key permits, the agent can do, so extra permissions raise the potential damage if it behaves unexpectedly.

The developer should issue a key limited to the permissions the drafting task needs and store that as the `secret_value`. The credential's `allowed_hosts` and `injection_location` settings govern which hosts and request parts get the secret; the key's permissions govern the available actions.